**A credential warning on every web request in PHP**

A PHP web server's log may gain the same line for each request it handles after an upgrade to the Anthropic PHP SDK release for Claude API version `2026-10-21`: `Anthropic: ANTHROPIC_API_KEY and ANTHROPIC_AUTH_TOKEN are both set. Using ANTHROPIC_API_KEY.` The cause is a client created with no credential argument in an environment that defines both variables. That client sends the key and leaves its `authToken` property empty. Removing the unused variable ends the message. The SDK limits it to once per process, which amounts to once per request on a web server, and writes it through `error_log()`.